**What goes in the quality rule? Terse version, please. Claude API workload, many latency changes, one eval.**

Rule 2 of a measured latency search has two parts. The first is the quality bar stated as a number, which is either the bar the user chose or the default. The second is the test for clearing it, for example that the lower end of the interval over tasks is at or above the bar. Keep its scope in mind: the bar decides what is kept, and it never decides what is tested. A change that you suspect will lower quality isn't struck from the plan on that account. It gets tested, and the measured result is then judged against the bar.